**I set downloads to `none` in Claude Desktop, so the files on our SSH host are locked away from users now, correct?**

No. Setting `remoteFileDownloads` to `none` (read by Claude Desktop 5.1231.0 or later) stops users from downloading any file from an SSH host or a WSL Code session, but it isn't a security boundary. Users can still open those same files inside Claude Desktop, and Claude can still read them. If the goal is to restrict which files a person can reach at all, the place to do it is the host: review the rights of the SSH user that the session runs as.